A graduate student is building a timeline of how discovery standards developed around the Model Context Protocol (MCP). She has notes on MCP Server Cards but cannot place when the group behind them was formally chartered.

The MCP Server Card Working Group recorded its initial charter on 2026-03-26, and that is the only entry in the charter's changelog. The charter set the group's mission: to define what constitutes an MCP Server Card, the standardized document format it must follow, and how clients discover a card for a given server. For her timeline, March 26, 2026 is the date to cite for the initial charter, and the work item statuses listed in it, such as SEP-2127 in Draft, come from that version.